On call and away from her workstation, a site reliability engineer notices that the Claude Code session she drives from her tablet can no longer use Slack until someone authorizes it again. She does have SSH access to the workstation.

That access is enough. With Remote Control, which connects the Claude mobile app or claude.ai/code to a locally running Claude Code session, the authorization link for a claude.ai connector comes from a terminal on the machine where the session runs. She connects over SSH and runs `claude mcp login`, putting the connector's name in quotes:

```bash
claude mcp login "claude.ai Slack" --no-browser
```

The command prints a claude.ai link and exits. She opens that link in the browser on her tablet and completes the authorization on claude.ai. The command itself can't be run from the mobile app or the web.